A request to the vendor, with enablement done workspace by workspace, is how Cross App Access (XAA) gets turned on in one product that accepts Identity Assertion JWT Authorization Grants (ID-JAGs). Accepting an ID-JAG is the job of the MCP server's authorization server in Enterprise-Managed Authorization for MCP. The capability is early access and belongs to the Enterprise plan of Scalekit.